**Do I have to host the agent loop myself with Claude Managed Agents?**

*I've built agents before by writing a while-loop around model calls and running tools on my own servers. Is Managed Agents a library for that, or something else?*

It's a hosted service. With Claude Managed Agents, Anthropic runs the agent loop, the sandbox where tools execute, and the infrastructure underneath both. Your part is defining the agent: its tools, skills, model and system prompt, along with a description of the environment it runs in. The loop you used to write and operate moves to Anthropic's side. If you want tool execution to stay on your own worker, a `self_hosted` environment allows that, while Anthropic continues to run the loop.